The Similarweb plugin for Claude lets a user research any website or app with Similarweb's market intelligence data, according to its listing in the Claude marketplace. The listing names four kinds of work it supports: analyzing competitor traffic, uncovering top keywords, exploring audience demographics, and benchmarking performance across industries. All of these, it says, are done through simple prompts.